**What a locally launched MCP server can read under the MCP Inspector**

Running as the same user as version 2 of the MCP Inspector, a stdio server can reach your catalog, `oauth.json` and the `secrets.json` file store by itself. It can usually also view `/proc/<pid>/environ` for the Inspector process, where `MCP_INSPECTOR_SECRET_KEY`, the key that encrypts that store, lives when set. The variables it inherits are few: `HOME`, `LOGNAME`, `PATH`, `SHELL`, `TERM` and `USER` on macOS and Linux, along with its own `env:` entries. That filter is the environment allowlist, and it keeps things tidy without isolating the process.